**A federation rule's issuer ID stays fixed**

An existing federation rule in the Claude API cannot be moved to a different issuer ID by updating it. Update Federation Rule can replace values such as `name`, `description`, `match` and `target`, but it treats `issuer_id` as immutable. The issuer can still be read from the 200 response, because the returned `FederationRule` object identifies it in two fields, by ID in `issuer_id` and by name in `issuer_name`.